**Finding out whether eval tests catch mistakes**

Thin tests let incorrect solutions pass, so a good score in an eval of a Claude application may overstate quality. To learn whether this is happening, author a solution that looks reasonable and contains an intentional error, then submit it for scoring. A failing result is the expected outcome. If the flawed solution passes instead, the tests need to be more thorough, because the test-based grader is too lenient.